# Flash Cards: Models That Work with Claude's Web Fetch Tool

Web fetch is the Claude Platform tool that retrieves full content from specified webpages and PDFs.

**Which Opus models support web fetch?**
`claude-opus-5-6`, `claude-opus-5-5`, `claude-opus-5`, `claude-opus-4-8`, `claude-opus-4-7`, `claude-opus-4-6` and `claude-opus-4-5-20251101`.

**Which Sonnet models?**
`claude-sonnet-5-6`, `claude-sonnet-5-5`, `claude-sonnet-5` and `claude-sonnet-4-6`.

**Which Haiku models?**
`claude-haiku-5-5` and `claude-haiku-4-5-20251001`.

**Which Fable and Mythos models?**
`claude-fable-5-2`, `claude-fable-5-1`, `claude-fable-5`, `claude-mythos-5-2`, `claude-mythos-5-1`, `claude-mythos-5` and `claude-mythos-preview`.

**What is dynamic filtering?**
A capability of `web_fetch_20260209` and later tool versions. Claude writes code and runs it over the fetched material, so that only relevant information reaches the context window. Fewer tokens are consumed, and response quality is maintained.

**Does every supported model get it?**
No. It is available with Claude 4.6 and later models and with Claude Mythos Preview. `claude-opus-4-5-20251101` and `claude-haiku-4-5-20251001` can fetch but fall below that line.

**How does dynamic filtering affect Zero Data Retention (ZDR)?**
It is the reason that `web_fetch_20260209` and later versions are not eligible for Legacy ZDR or EFS ZDR by default.

**Can a Claude 4.6 or later model still lack filtering?**
Yes, because hosting matters as well. Web fetch is offered with and without dynamic filtering on the Claude API, Claude Platform on AWS, Claude Models on Google Cloud (Anthropic managed) and Microsoft Foundry, but Foundry deployments hosted on Azure have no dynamic filtering, response inclusion or cache bypass.

**Where does Claude Mythos Preview have web fetch?**
On the Claude API and Microsoft Foundry.